Reviewing a junior colleague's pull request, Gustavo notices that the chat bridge parses "yes" replies first and checks who sent the message afterward. A stranger could approve a command.

The bridge is a Claude Code channel, an MCP server pushing chat into a session, with permission relay for remote tool approvals. Its inbound handler needs a fixed order: gate on the sender, then look for a verdict, and forward as chat only if nothing matched.

```ts
const PERMISSION_REPLY_RE = /^\s*(y|yes|n|no)\s+([a-km-z]{5})\s*$/i

async function onInbound(message: PlatformMessage) {
  if (!allowed.has(message.from.id)) return

  const m = PERMISSION_REPLY_RE.exec(message.text)
  if (m) {
    await mcp.notification({
      method: 'notifications/claude/channel/permission',
      params: {
        request_id: m[2].toLowerCase(),
        behavior: m[1].toLowerCase().startsWith('y') ? 'allow' : 'deny',
      },
    })
    return
  }

  await mcp.notification({
    method: 'notifications/claude/channel',
    params: { content: message.text, meta: { chat_id: String(message.chat.id) } },
  })
}
```

In this TypeScript, `allowed` is the sender allowlist and `mcp` is the server. Channels are in research preview; Team and Enterprise organizations must explicitly enable them.